A data analyst named Tomás is preparing a new laptop. He plans to use Preset CLI Skills, a plugin in the Claude marketplace for shell, scripting, and CI/CD workflows, and he needs to know which Python package contains the command-line tool behind it. The plugin's listing gives two different names. The command-line interface, or CLI, that drives the plugin's workflows is `sup`. The package that distributes it on PyPI, the Python Package Index, is `superset-sup`. The difference matters because the short name of the tool and the name of the package don't match. When Tomás looks on PyPI, the name to search for is `superset-sup`, and the tool he gets for his Preset shell work is the one called `sup`.